**Timeline: Claude Code's Code Review, from preview to credit deadline**

**Before October 15, 2026.** Code Review, the Claude Code feature that checks pull requests for bugs, was in research preview. Anthropic is itself a user: it runs Code Review on its own pull requests and says that doing so reveals where reviews slow its engineers down.

**October 15, 2026.** Anthropic announced that Code Review was out of research preview and generally available to Claude Team and Enterprise organizations. Getting started takes three actions by an admin: enabling Code Review in the Claude Code settings, installing the GitHub App, and selecting the repositories to run reviews on.

**After an admin enables it.** Reviews start automatically whenever a new pull request arrives. Developers do not need to configure anything.

**January 15, 2027.** Anthropic set this date as the deadline for a credit offer announced with the launch. Eligible Claude Enterprise organizations could claim at least $10,000 in Code Review credits by then, and terms apply.

**Thirty days after claiming.** The credits expire at this point, so the expiry date depends on when an organization claims them. As an illustration, credits claimed on November 1, 2026 would expire on December 1, 2026, well before the January 15, 2027 claim deadline.